**Q: So the MCP interceptors effort is going to define how Claude Code runs its hooks internally, right?**

It won't. The MCP Interceptors Working Group standardizes the protocol-level interface for interceptors and leaves host internals alone. Interceptors are a proposed Model Context Protocol (MCP) primitive for validating and transforming context operations. Client-specific hook implementation details are declared out of scope, and Claude Code's internal hook execution engine is the example that the group's charter gives. The shared word "hook" may be what misled you: the group does specify lifecycle event hooks for MCP operations such as tool calls, resource reads, and sampling, but those are protocol-level specification work. How a particular client executes its own hooks is not something this group defines.